Each new franchisee of a home-cleaning brand gets a scheduling account, and an onboarding job stores its login for Claude. One morning the job stops with `400` and `credential_limit_exceeded`, though the new login looks like all the others.

The request is being refused because the Claude Tag Bundle is full. With the Claude Tag API (beta, Claude Enterprise organizations only), you can add credentials until a Bundle holds 100, and further additions return that error. The 100 includes credentials that people added, so the job's own tally can be lower than the number that matters.

For the true count, the developer pages through `GET /v1/organizations/claude_tag/bundles/{bundle_id}/credentials`. Deleting logins of closed franchises with `DELETE /credentials/{credential_id}` brings the count down. Any that are read-only must be deleted by a person in claude.ai.